Visitors using a museum guide on Claude Fable 5.1 often refer to what was said two rooms ago, so the Python backend summarizes the early tour and keeps the last few turns word for word. Those kept turns then fail on the Claude API.

Fable 5.1 has preserved thinking: a `thinking` block is valid only behind the messages that originally preceded it, and the summary has replaced them. When client-side compaction keeps a verbatim tail, the `thinking` and `redacted_thinking` blocks come out of the retained turns, while text and tool calls stay.

```python
def without_thinking(blocks):
    return [b for b in blocks
            if b["type"] not in ("thinking", "redacted_thinking")]
```

The strip should be deterministic, so later requests send identical bytes. It has a cost: a rolling keep-last-N scheme loses that reasoning at every compaction.